**Progressive disclosure in SKILL.md**

Progressive disclosure is a three-level system for Claude skills, and its first level is the frontmatter metadata, which tells Claude when a skill should be used without loading all of it into context. For the instructions themselves, Anthropic's "The Complete Guide to Building Skills for Claude" applies the idea this way: "Keep SKILL.md focused on core instructions. Move detailed documentation to references/ and link to it." SKILL.md is the skill's required main file.